While building a sales assistant that sometimes makes slides and sometimes makes spreadsheets, a developer wonders whether Claude has to read every full how-to guide up front just to know what it can do. His fallback plan is a hand-written menu of abilities in the prompt.

Agent Skills in the Claude API handle discovery through progressive disclosure, in which a Skill's content is loaded in levels. At the first level, Claude loads only each Skill's metadata at startup, meaning its name and description, and uses it to determine which Skills are available. The full instructions are not loaded yet.

The developer can see this metadata through the Skills API list call, which in the Python SDK is `client.skills.list(source="anthropic")` for Anthropic-managed Skills. The second level comes later: once a request matches a Skill, such as a presentation request matching `pptx`, that Skill's full instructions are loaded.